**How to trace which geography serves a Claude Managed Agents session**

Model requests in a Claude Managed Agents session run in an inference geo, either `"us"` (US-based infrastructure only) or `"global"` (any available geography). To work out which value applies, look at three places in this order.

1. **The session's creation.** A session can be given its own `inference_geo` when it is created. That override lets a single session run in a different geography from the one its agent names.
2. **The agent's model configuration.** With no override, look for an `inference_geo` pin on the agent. A pin fixes the geography for sessions running that agent.
3. **The workspace.** An agent carrying no pin takes the workspace's default inference geo on each request.

Suppose an agent built on Claude Haiku 5.5 is pinned to `"global"`. Nine sessions start without an override and use `"global"`. A tenth is created with `inference_geo` set to `"us"`, and only that session's model requests are kept to US infrastructure.

This agent can use data residency in two places, because Claude Haiku 5.5 supports it through Managed Agents on the Claude API and on Claude Platform on AWS. On Claude Models on Google Cloud (Anthropic managed), Claude Haiku 5.5 has data residency through the Messages API only.

Keep workspace geo out of the trace. It is an independent setting for where data rests and where endpoint processing such as code execution happens. On Claude Platform on AWS nobody can configure it, and a Managed Agents session there always runs with workspace geo `"us"`, even when its inference geo is `"global"`.